**Managing hosts and finding videos on a Zoom Events hub**

Removing a host from a hub takes both the hub ID and the host's user ID, through the operation `deleteHubHost`:

```
DELETE /zoom_events/hubs/{hubId}/hosts/{hostUserId}
```

At `/zoom_events/hubs/{hubId}/hosts`, POST creates a new host (`createHubHost`) and GET lists the hosts (`gethubhostList`). A hub's videos come from GET `/zoom_events/hubs/{hubId}/videos` (`ListHubVideos`), and the hubs themselves from GET `/zoom_events/hubs` (`getHubList`). The Zoom plugin in Anthropic's `knowledge-work-plugins` repository lists these under the Hubs tag of the Zoom Events API.